A résumé-design site's admin panel, written in Ruby, has a button labeled "Remove template" that calls `client.beta.skills.delete()` on a Claude Skill. Before upgrading to Ruby SDK 1.67.0, the developer wants to know what the confirmation dialog should warn about.

It should warn that everything goes. In the August 27, 2026 SDK versions (Python 1.2.0, TypeScript 0.122.0, Go 1.68.0, Java 2.59.0, Ruby 1.67.0, and C# 12.44.0), `client.beta.skills.delete()` deletes a Skill together with all of its versions.

The same releases brought a rename. The beta Messages type for the container Skill reference, formerly `BetaSkill`, became `BetaContainerSkill`. As part of the upgrade, the developer should search the codebase for `BetaSkill`, switch each use to `BetaContainerSkill`, and reword the dialog to say that all versions will be deleted.